Additional workspaces, created inside a single Claude Platform organization, divide Claude API usage by project, environment, or team. Billing and administration remain centralized while the work is separated. An organization can have a maximum of 1,000 workspaces by default. That count skips two categories: workspaces that have been archived, and the default workspace that every organization has.